**The credential-file check on `sharepoint_upload_file` and `sharepoint_update_file`**

`sharepoint_upload_file` and `sharepoint_update_file` in the local Microsoft 365 connector can save a device file to SharePoint or OneDrive from its path (Claude Desktop 19.9903.0 or later). For such calls, Claude Desktop refuses two kinds of file: one whose name marks it as a credential file, such as `.env`, and one that a `Read` deny rule covers. The check applies only to saving by path. Claude can still place content that it has already read into the call itself.